**Our plugin record shows two different version IDs. I assumed members always get the newest upload, so is something broken?**

Nothing is broken: the newest upload is not always the one members get. A plugin object in the Claude Enterprise Plugins API tracks two versions separately. `served_version_id` identifies the version members are served, and `latest_version_id` identifies the newest version stored. A plugin pinned to an earlier version looks like this:

```json
{
  "served_version_id": "pluginver_01Km7tL4pR9xF5sU2zV3jP6q",
  "served_version_pinned": true,
  "latest_version_id": "pluginver_01Jd5sK2nQ8wE4rT6yU1iO3p"
}
```

With `served_version_pinned` set to `true` and the two IDs differing, the newer version exists in storage but is not being served. Choosing the served version, whether to roll back or promote, is done with `POST /v1/organizations/plugins/{plugin_id}`, which requires the `write:plugins` scope.